A school-bus routing assistant calls `POST /v1/messages` and lets the server remember each dispatcher's chat. Wanting to clear a conversation when a shift ends, the developer finds Claude Platform endpoints with "thread" in their description and starts wiring them in.

Those endpoints belong to something else. Session threads live inside a Managed Agents session and are a separate feature with their own endpoints. The routing assistant uses message threads, a beta feature that exists only on the Messages API, set through the `thread` request field and the header `message-threads-2026-08-12`.

Message threads have no API for listing, reading or deleting them. A thread expires 5 minutes after its last request, and the API deletes it no more than 1 hour after its last use. To begin a fresh shift, the assistant sends a new request with `"thread": {"type": "create"}`, and any history screen draws on the app's own copy of the messages.